An organization may want Claude to stay out of Excel workbooks, PowerPoint decks, Word documents, and Outlook email that carry certain Microsoft Purview sensitivity labels. On Enterprise plans it can choose those labels, after which Claude leaves labeled content unread and the user sees a message in the add-in's task pane. Not every file or surface is covered, which means the organization still needs its own access controls. The feature that does this in the Claude Office add-ins is called sensitivity label blocking.